**An agent that digs itself deeper when stuck**

The backend of a bike-share service is built partly by a Claude Sonnet 5 agent. When a schema choice goes wrong, an engineer stops the session, pastes the problem into a stronger model and carries the answer back by hand.

Claude Managed Agents (beta) can do this inside the turn. An advisor is a model that the session's primary thread consults for strategic guidance: planning an approach, moving past an obstacle, or reviewing work before finishing. The system prompt can state when to consult it, as in this Python SDK call:

```python
agent = client.beta.agents.create(
    name="Backend engineer",
    model="claude-sonnet-5",
    system="You implement backend features end to end. Consult the advisor before major backend design decisions.",
    multiagent={
        "type": "multiagent_20261001",
        "advisor": {"type": "enabled", "model": "claude-opus-5-6"},
    },
)
```

Only the primary thread can consult the advisor; subagents can't. Advisor models are not available on Amazon Bedrock.